**We signed up for Claude Models on Google Cloud, the Anthropic-managed one. I added `Anthropic.Vertex` to my C# project because it's Google. Did I pick the right thing?**

No, `Anthropic.Vertex` is for the Google-managed offering. For Claude Models on Google Cloud (Anthropic managed), the Anthropic C# SDK has a different NuGet package, `Anthropic.GoogleCloud`, and the client to use is `AnthropicGoogleCloudClient`. That client is in beta.

```bash
dotnet add package Anthropic.GoogleCloud
```

To specify your workspace ID, either set `WorkspaceId` on a `GoogleCloudClientOptions` value or set the `ANTHROPIC_GOOGLE_CLOUD_WORKSPACE_ID` environment variable. The `GoogleCloudClientOptions` value is optional, so you can leave it out and supply the workspace ID through the environment variable.